**One client has taken over my main Claude Duet thread. If I split that conversation off, will I have to explain everything again?**

You won't lose the memory. Claude Duet, the proactive agent, offers channels for this situation. A channel is a separate thread that has the same memory as your main one, so moving a topic there doesn't mean starting with a blank slate.

The time to start a channel is when a single topic begins to fill your main thread. In your case, open a channel for that client and continue the discussion there, which leaves the main thread free for the rest of your work.